**My grant season runs for months, and honestly the picture shifts every time I submit something. Is Claude's options chart a one-time planning exercise, or can I keep using it?**

You can keep using it. Hover over the grant options chart in Claude.ai chat and choose Save as Artifact, which lets you come back to the chart mid-season. The routine from then on is short: submit a grant, tell Claude, and have the chart redrawn with the new landscape. Saying that you submitted the R03 and asking for a redraw, for example, moves that grant to in-progress and re-ranks the remaining dots. Saved this way, the chart is a working surface you return to as the season goes.